**How to talk to a Managed Agents session and watch its output**

These steps use the beta Claude Managed Agents HTTP API. Send `anthropic-version`, your API key and `anthropic-beta: managed-agents-2026-04-01` on each request.

1. **Save an agent.** Call `POST /v1/agents` (CreateAgent) before anything else. An agent is a stored configuration, and sessions need one that was created in advance.
2. **Open a session.** Call `POST /v1/sessions` (CreateSession) and reference the agent, for example with the bare ID string `agent_abc123`, which selects its latest version.
3. **Send input.** Post to `/v1/sessions/{session_id}/events` (SendEvents). A user message and a tool result are both sent this way, as events.
4. **Read output.** Two endpoints return a session's events. `GET /v1/sessions/{session_id}/events` (ListEvents) returns paginated results and suits polling. `GET /v1/sessions/{session_id}/events/stream` (StreamEvents) delivers them over server-sent events (SSE).
5. **Opt in to live previews if you want them.** StreamEvents takes an optional `event_deltas[]` parameter whose value is `agent.message` or `agent.thinking`. With it, the stream carries the preview events `event_start` and `event_delta`.

```
GET /v1/sessions/{session_id}/events/stream?event_deltas[]=agent.message
anthropic-beta: managed-agents-2026-04-01
```

6. **Manage the session afterward.** `GET /v1/sessions/{session_id}` (GetSession) returns its details, `POST` on the same path (UpdateSession) changes it, and `GET /v1/sessions` (ListSessions) pages through your sessions. To finish, call either `DELETE /v1/sessions/{session_id}` (DeleteSession) or `POST /v1/sessions/{session_id}/archive` (ArchiveSession). Sessions support both, whereas agents can only be archived.